**I liked dictating notes in the Claude Science desktop app, but now I'm wondering: was it always listening, and who handled my voice?**

It wasn't always listening. The Claude Science desktop app streams dictation audio to Anthropic's speech-to-text service only while a member dictates. What happens when the app can't use that service depends on the version. From version 0.1.75, dictation doesn't start. Before version 0.1.75, in a browser such as Chrome or Edge, the app fell back to the browser's built-in speech recognition, and that browser's vendor then processed the audio. So on an older version in such a browser, the vendor may have handled some of your dictation. The standalone app has closed, and Claude Science is now in Claude.